A customer of a market-research assistant complains about a charge for an answer that broke off halfway. The developer had promised that interrupted answers cost nothing and now needs to know if that was accurate.

The assistant uses linked billing, the Claude Platform OAuth beta feature that charges Claude API requests to a customer's Claude organization. The answer was cut by `linked_organization_billing_unavailable`, an error that, after Claude has started a reply, usually means the organization's credit ran out.

No one pays for the reply that was cut, neither the customer nor the developer. Finished steps are treated differently: if the request had already completed a step, such as Claude's turn before a web search, the customer pays for that step. The developer's promise needs that exception, since a research request that searched before being cut still leaves the customer a charge for the completed step.